**Charging and paying: two skills in Circle Skills compared**

The Circle Skills plugin in the Claude marketplace has one skill for each side of a paid call made in USDC, a stablecoin. The skill accept-agent-payments serves the party who wants to be paid, and pay-via-agent-wallet serves the party who wants to use a paid service.

| | accept-agent-payments | pay-via-agent-wallet |
|---|---|---|
| Who it is for | A developer with something to monetize | A user who wants to use a paid service |
| What is involved | An API, endpoint, service, model, dataset, tool or agent-facing resource | A paid API call, an online lookup, a data search, or prices, odds or stats |
| Payment approach named | Circle USDC pay-per-call payments, Gateway Nanopayments, x402 and HTTP 402 | Automatic USDC payment |

A developer who has built a dataset and wants to charge for each call to it fits the description of accept-agent-payments. Someone who wants to fetch prices from a paid API, with the USDC payment made automatically, fits pay-via-agent-wallet, whose description extends to any paid service.

Putting USDC into a wallet is the job of a third skill, fund-agent-wallet. Working through the `circle` CLI, Circle's command-line tool, it funds a Circle agent wallet with USDC. It covers two top-level paths, and one of them is a fiat on-ramp, meaning that USDC is bought with USD. The skill's description says that payments are gas-abstracted: users can pay with USDC alone, and no ETH is required.